The settings screen of a poetry-workshop app for iPad will have a picker grouped into Opus, Sonnet and Haiku. Before filling it, the designer asks which versions the app can really reach through Apple's framework.

The app uses Claude for Foundation Models, the beta Swift package for Apple's Foundation Models framework on the OS 27 betas. In those three families it supports:

- **Opus:** `claude-opus-5-6`, `claude-opus-5-5`, `claude-opus-5`, `claude-opus-4-8`, `claude-opus-4-7`, `claude-opus-4-6`, `claude-opus-4-5-20251101`
- **Sonnet:** `claude-sonnet-5-6`, `claude-sonnet-5-5`, `claude-sonnet-5`, `claude-sonnet-4-6`
- **Haiku:** `claude-haiku-5-5`, `claude-haiku-4-5-20251001`

Each picker row maps to a `ClaudeModel` value in code. Compiled-in constants mirror the API IDs, as `.opus5` does for `claude-opus-5`, and `ClaudeModel` in Xcode shows which ones the installed release has. An ID with no constant can be used by constructing a `ClaudeModel` with explicit capabilities.